**Advisor questions about the estate-and-tax-brief skill**

*What is it for?* The skill belongs to Claude for Financial Advisors, Anthropic's plugin in the GitHub repository anthropics/claude-for-financial-advisors. It produces an estate and tax brief ready for a meeting with a household, and its aim is to show the advisor whether that household's accounts are set up the way its estate plan intends.

*How is it started?* Its listed triggers include short requests such as "estate brief", "estate meeting brief" and "estate and tax brief". Client-specific wording is also listed: "estate plan review for [client]", "check [client]'s trust funding", "are [client]'s beneficiaries up to date" and "does [client]'s estate plan match their accounts".

*Will it change anything in the firm's systems?* Its only write is optional. Flags that the advisor approves can become follow-up tasks in the CRM, and those tasks are created only with the advisor's approval.

*Can it fix a problem it finds?* The skill says it never drafts trust language, gives legal advice, retitles an account or changes a beneficiary.

*Why might Claude say a connector can be enabled in this chat?* `ListConnectors` is the registry tool that reports on connectors. When it returns entries, the skill has Claude go by the `enabledInChat` field and not `connected`. A connector showing `connected: true` and `enabledInChat: false` is authenticated but turned off for the current chat, and the instruction is to tell the advisor it can be enabled there instead of calling it unconnected. If `connected` is absent or `null`, the skill treats the connector's state as unknown and not as disconnected.